The day before a product launch, an ad trafficker named Noor has a batch of new banners to check. She needs to confirm that they are formatted properly, look right, send people to the correct pages, have been approved and suit the places where they will run in Google Display & Video 360 (DV360).

The `dv360-creative-qa` skill covers those checks on creatives, meaning the ads themselves. It is included in Display & Video 360 Skills - Automations.app, a plugin in the Claude marketplace that provides 12 AI agent skills for DV360. According to the plugin's listing, the skill reviews DV360 creative formatting, preview, landing destinations, creative approval and inventory compatibility. Each of Noor's five concerns matches one item in that list, in the same order.

She gets the skill by selecting "Add to Claude" on the plugin's marketplace listing.